The thread list of a Claude Managed Agents (beta) session includes advisor threads, which the platform spawns when the primary thread consults an advisor model for guidance. Two fields describe such a thread. Its `parent_thread_id` is the primary thread, and its `agent` is the advisor form naming the model you configured. With `claude-opus-5-6` as the advisor, `agent` is:

```json
{ "type": "advisor", "model": "claude-opus-5-6" }
```

Sessions on Amazon Bedrock have no advisor threads, because advisor models aren't available there.